Arranging a form in DevExpress WinForms can be done with `LayoutControl`, which has three layout modes (free, flow and table) and supports groups, tabbed groups, size constraints and customization at runtime. It is one of the form layout and docking controls that DevExpress addresses in the Dx Winforms plugin for Claude. The skill that handles them is called `devexpress-winforms-layout`.